No findings in `node_modules` or a virtual environment should be expected from a codebase scan by the Claude Security plugin for Claude Code, unless the scan was pointed at that code. The scan is told to read vendored and installed third-party code only to understand the user's own. A change to that code is still reviewed when the job is a scan of changes. On large repositories, attacker-reachable code gets the attention, with tests, fixtures and generated code as background. Real keys committed in fixtures are still looked for, by a dedicated secrets pass.